A tuple of exception types could be called `RETRYABLE_EXCEPTION_TUPLE`, which describes its construction, or `TRANSIENT_ERRORS`, which describes its meaning. Contributors to the Anthropic SDK for Python are told to choose the second kind of name. They are also told not to paste a constant's value wherever a default shows up in a signature or docstring; the named constant goes there instead. Both instructions come from the style notes of `CLAUDE.md`, the guide for working in the anthropics/anthropic-sdk-python repository.